A per-tool time limit is something the developer adds to slow work in an async tool loop on the Claude Messages API, where slow tools run in the background. Its purpose is to make sure that every call ends. Replacing a stand-in tool with real work calls for one more check: the cleanup code that runs when the loop stops must still be able to stop that work, and that includes any child processes the work started.